**Three-year-old system prompt, new model. What do I cut first for Claude Opus 5?**

Look for three kinds of instruction. The first is verification steps, such as "include a final verification step for any non-trivial task" or "use a subagent to verify." The second is re-check requests, such as "double-check your answer" or "re-verify before responding." Claude Opus 5 verifies its work and fixes its own mistakes unprompted, so both kinds add cost without making results better.

The third kind matters if you run Claude Opus 5 with thinking disabled: any rule telling the model not to think or not to reason. Remove it, because that sort of instruction increases how often `<thinking>` tags and other internal XML tags leak into the visible response.